**What AWS setup comes before my first Claude call on Bedrock?**

*New to AWS here. What has to be on my laptop before I try Claude on Amazon Bedrock's `bedrock-runtime` endpoint, and how can I tell that it's working?*

Start with an AWS account that has programmatic access configured. Then install the AWS CLI at version `2.13.23` or newer. Set your credentials with the AWS configure command. You can also find them in your AWS dashboard: open **Command line or programmatic access** and follow the directions in the modal window. To confirm that the credentials work, run:

```bash
aws sts get-caller-identity
```

After that check passes, install one of Anthropic's client SDKs or an AWS SDK such as `boto3`.